**`BetaManagedAgentsSpanModelUsage` and `BetaManagedAgentsSessionRefusalStopDetails`**

`BetaManagedAgentsSpanModelUsage` is an object in the beta Claude Managed Agents API that gives token usage for a single model request, so its scope is one request and not a whole session. `BetaManagedAgentsSessionRefusalStopDetails` is another object in the same API, and it provides structured information about a refusal. Both are defined among the types of the session Events API.